An office manager knows which apps his nonprofit uses, but the Claude plugin he is customizing also needs the identifier of the organization's own workspace, and he has never written it down. The cowork-plugin-customizer skill in Anthropic's knowledge-work-plugins repository treats this as an organization value rather than a tool name. Its reference file search-strategies.md, which gives query patterns for gathering organizational context, has an entry for workspace/project IDs under the heading "Finding Organization Values."

The entry gives two directions. The first is to search for existing integrations or bookmarked links. The second is to look for admin/setup documentation. Unlike the file's entries for chat or CRM tools, this one lists no quoted keywords and instead names the places to check. At the nonprofit, that could mean a saved link to the workspace or a setup guide left by whoever first configured it.